**Q: I'm setting up a fresh Visual Studio project for the Zoom Video SDK on Windows. Which folders does the compiler need to know about so that it can find the headers, and where do I enter them?**

Enter them under C/C++ → General → Additional Include Directories. The Visual Studio configuration in the Zoom plugin's Build Errors Guide, published in Anthropic's knowledge-work-plugins repository, lists three folders for the Zoom Video SDK for Windows:

```
$(SolutionDir)SDK\h
$(SolutionDir)SDK\h\helpers
C:\vcpkg\packages\jsoncpp_x64-windows\include
```

The first two hold the SDK's headers, with the `helpers` subfolder listed as its own entry. The third holds the headers of the jsoncpp library, at the path that the guide uses after installing `jsoncpp:x64-windows` through vcpkg in `C:\vcpkg`.